Bidders at an online antiques auction can ask for background on a lot while the clock runs. The answers from Claude Fable 5.2 (`claude-fable-5-2`) are what the auction house wants, but some finish after the hammer falls. The developer has considered trimming replies to a sentence or switching to another model, and likes neither idea.

Fast mode fits this case. It is available for Claude Fable 5.2 in Messages API requests and delivers faster output from the same model. The trade-off is cost: fast mode is charged at premium pricing, while the model's base price is $8 per million input tokens and $40 per million output tokens.

One sensible split is to use fast mode for questions asked during live bidding and leave catalog write-ups, prepared days ahead, without it. The Fast mode page in the Claude Platform documentation is Anthropic's guide to the feature.